A language-learning startup is comparing Claude models and effort levels to lower its bill. The planning sheet holds cost guesses made from intuition, and run after run comes in above the guess, so the team keeps paying to test options that could not have won.

An eval-driven cost search enters only cells (one model tier at one effort) projected under c*, the cost of the incumbent passing cell. Those projections should never come from priors alone. Early projections in one measured program ran about 2× optimistic, and optimistic projections under-prune: cells that really cost more than c* look affordable and get run.

The fix is to project from billing texture. Take the tier's token prices and multiply by a measured token profile matched to the candidate's effort, so a low-effort candidate uses a profile recorded at low effort.